**Judging the health of an applied key**

The absence of a reported refusal is no proof that a customer-managed key is working for Claude on Google Cloud's Agent Platform. For a region with `active` status under `cmek` in the beta Google-managed project data controls, the reason Google Cloud KMS refused the latest use of the key appears in `error`, which is `null` when the region has nothing to report. Two RFC 3339 timestamps accompany it. The last successful answer from Google Cloud KMS for the key is recorded in `last_checked_at`, which can be `null`. The most recent change to `active` is recorded in `validated_at`.